**Q: Caching and thinking in `shopping_agent_runtime`: how are they set per call?**

In the `shopping_agent_runtime` package of anthropics/commerce-agents, the shopping agent's turn loop on the Messages API, every model call carries a cache breakpoint on the newest persisted message. This behavior is named `rolling_conversation_cache`. The breakpoint is placed on the outgoing request only, so it isn't added to the `messages` list that the host stores.

Each model call also sends thinking, in the mode given by `thinking_mode` and at the effort given by `thinking_effort`. Both the rolling breakpoint and the thinking settings apply to each model call, and they are among the behaviors this runtime adds to `shopping_agent.executor`.